**Is the "fingerprint" in Claude's cache diagnostics just a compressed copy of my prompt? The name makes me think my text is in there somewhere.**

It isn't a copy. Cache diagnostics, the Messages API feature that compares two requests to show where a prompt prefix diverged, builds its fingerprint from two ingredients only: cryptographic hashes and token-count estimates. Raw prompt content is never part of it.

The same holds on the output side. For this feature, Anthropic stores neither the raw text of your prompts nor the raw text of Claude's replies. When you send a follow-up with `diagnostics.previous_message_id`, the API builds a fingerprint for the new request and checks it against the stored one. That comparison is the fingerprint's only job, and Anthropic doesn't use it for any other purpose.